Any address a sandbox can reach is somewhere a prompt-injected agent could send data. With self-hosted Claude Managed Agents on Kubernetes, start by asking what network the commands truly need. No network points to `closed`, bearing in mind that it breaks `pip install` and website requests with `curl`. A known set of hosts points to `gateway`. The entire internet points to `publicInternet`, which is suitable only when the agents touch no untrusted content and no sensitive data. Record the most restrictive workable choice as `egress.mode` in `cma-values.yaml`.